**Is it true that someone at Anthropic says models like Claude are "grown" rather than built? And why would that matter for my agent code?**

It is true. Anthropic's April 2026 article on agent harness design cited co-founder Chris Olah, who says generative AI systems like Claude are grown more than they are built. Researchers set the conditions to direct growth, but the exact structure or capabilities that emerge aren't always predictable.

The article tied this to agent harnesses, the software scaffolding of loop, tools, context management and guardrails around a model. It argued that a harness encodes assumptions about what Claude can't do on its own, that those assumptions grow stale as Claude gets more capable, and that they should be tested as that happens.